**Making age and mismatches visible in a quote**

A prior job priced in a different material market is still a useful comparable, but only if its age is visible, so each old cost figure carries the closing date of its work order. Material whose price is volatile is dated too, with a caveat on the quote's validity. Differences in currency or units between the customer's RFQ and the cost data are raised openly, not converted unannounced, and an unachievable delivery date is not passed along quietly. These edge cases appear in `quote-build`, the quoting skill in Anthropic's Claude for Manufacturing plugin.